**Reading "1250" as $12.50 in skill analytics**

A monetary value of "1250" on a skill usage row means $12.50, not $1,250, because amounts are expressed in cents and delivered as decimal strings. This format applies to `attributed_list_price` and to `estimated_overage_spend`, and the latter may include fractions of a cent. Both are returned by Get Skill Usage, the Claude API endpoint `GET /v1/organizations/analytics/skills` for Claude Enterprise organizations holding a `read:analytics` key. The unit is the minor unit of the row's `currency` field, an uppercase ISO-4217 code that reads "USD" if at least one amount is present and is null if neither is.